# Worked example: twenty papers on AI in K-12, mapped by Claude

A grad student has finished twenty papers on AI in K-12 education and can no longer tell which ones extend each other and which talk past each other. Losing the overall shape of a debate in this way is a good reason to ask Claude for an inline literature map, so the student attaches notes and asks who agrees with whom and where the real disagreements are.

**The first map.** Claude draws five clusters, each a group of papers sharing a claim: AI literacy, AI-powered pedagogy, Student agency, Assessment & analytics, and Critical & equity. Tension lines join the camps that disagree. The expanded panel for AI-powered pedagogy lists its core claim, key voices, what they agree on, and blind spots.

**Opening a disagreement.** The student clicks a tension line. The map does not go away; Claude opens the detail below it, showing which papers take part in that tension.

**Correcting a boundary.** One placement looks wrong, so the student writes:

> I think the Williamson paper belongs between the analytics and critical camps, not inside analytics. Redraw with it as a bridge and show me what changes about the tension lines.

Claude redraws the map around the correction.

**Moving to prose.** With the map adjusted, the student asks:

> Draft the "state of the debate" section for my lit review from this map. One paragraph per cluster, then one per tension line.

Claude treats the map as the outline and writes the section, and the student edits the draft from there.